**Which `use` lines belong at the top of a Rust file that creates a budgeted Claude Managed Agents session?**

Two of them, because the Anthropic Rust SDK splits these beta types across two modules. The session-level types come from `anthropic::types::beta::sessions`, while the money types sit one level up in `anthropic::types::beta`:

```rust
use anthropic::types::beta::sessions::{
    BetaManagedAgentsBudget, BetaManagedAgentsSessionAsyncToolsParams, SessionCreateParams,
};
use anthropic::types::beta::{BetaCurrency, BetaMonetaryAmount};
```

From the first line you get the request parameters, the budget wrapper and the value that enables async tools. The second line supplies `BetaMonetaryAmount`, which holds the cap as a string of cents, and `BetaCurrency`, whose `Usd` variant selects US dollars.